An SEO specialist at a retail brand writes a single prompt that asks for the house tone, target keywords, contrasts with rival products and accurate facts. The drafts he gets back drop one requirement whenever he adds another, and he wonders whether any team has found a model that holds them together.

Alex Halliday, CEO of the content startup AirOps, reported his team's experience in Anthropic's case study: "The team also found that Claude reliably handled complex requirements without losing coherence." He called this a key factor for content workflows, because one generation step might involve brand voice guidelines, SEO constraints, competitive positioning and factual grounding simultaneously. Halliday named no model version for this finding. Beyond generating content, AirOps uses Claude Opus and Sonnet models inside its platform to help design and configure content workflows for its customers.